`/ip-legal:takedown` is a skill in the ip-legal (IP Counsel) plugin of Anthropic's GitHub repository anthropics/claude-for-legal. It handles three DMCA tasks: drafting a takedown notice, triaging a takedown notice the user received, and drafting a §512(g) counter-notice. Its argument hint is:

```
<--send | --respond | --counter> [context or path to incoming notice]
```

A user who has saved an incoming notice as a PDF can pass its path after the flag:

```
/ip-legal:takedown --respond ~/Downloads/youtube-takedown-notice.pdf
```